**Faster investigation of suspicious activity for fraud and security work**

Investigating suspicious activity and making sense of traffic patterns in less time is the benefit that Fingerprint claims for its Claude connector. The people it names as the intended users are fraud analysts, security teams and developers. The product that serves them is the Fingerprint MCP Server, which is listed in the Claude marketplace and ties Claude directly to the company's device intelligence platform.